**Design note: which `usage` fields our request log keeps**

Our service calls the beta Messages API (`POST /v1/messages`) and writes one log row per response. These are the columns taken from the `usage` object and the rules for interpreting them.

| Column | Source field | Meaning |
|---|---|---|
| Region | `inference_geo` | Geographic region where inference ran for the request, as a string |
| Tier | `service_tier` | `"standard"`, `"priority"` or `"batch"` |
| Speed | `speed` | Inference speed mode, `"standard"` or `"fast"` |
| Server tools | `server_tool_use` | Number of server tool requests |
| Output | `output_tokens` | Total output tokens |
| Output detail | `output_tokens_details` | Output tokens by category |

**Nullability.** The region, tier, speed, server tool and output detail fields can each be null, so their columns accept null. The value `"standard"` occurs in both `service_tier` and `speed`, which is why the two need separate columns.

**Billing uses `output_tokens`.** That number is the inclusive, authoritative total. `output_tokens_details` is a read-only decomposition of it, provided for observability. It can show, for instance, how many billed output tokens went to internal reasoning that may have been summarized before it was returned. Reports must not add the detail counts to the total, since the total already includes them.

**Compaction needs its own rows.** Compaction is the server-side request that summarizes a context being closed. Its tokens appear in `compaction` entries of `usage.iterations`, the per-iteration breakdown, and are not part of the top-level `usage` fields. A log built only from top-level numbers would miss them, so we write each `compaction` entry to a second table.